`response_inclusion` is a parameter of the Claude API's web fetch tool, available in `web_fetch_20260318` or later. It controls how fetch result blocks appear in the API response when a completed code execution call in that same response consumed the result. The default value is `"full"`. Microsoft Foundry deployments hosted on Azure support only `web_fetch_20250910`, which has no response inclusion control.